**I assumed every Claude Code sandbox option could go in the project's settings file. Is that true for things like letting sandboxed commands clone a repo?**

No. Several keys for Claude Code's Bash sandbox are limited to user settings (`~/.claude/settings.json`) or managed settings deployed by an organization. Three of them loosen what sandboxed commands may do:

- `sandbox.allowNewRepositories` lets them clone or create Git repositories in your working directory on macOS.
- `sandbox.allowAppleEvents` lets them send Apple Events on macOS.
- `sandbox.allowNestedUserNamespaces` lets them create user namespaces on Linux and WSL2.

None of the three is valid in `.claude/settings.json` or `.claude/settings.local.json`. For the cloning case on a Mac, set `sandbox.allowNewRepositories` in your user file or ask your administrator to deploy it.